**Which video layouts come back in a Zoom recordings response?**

Four view types appear among the multiple file types in a response, according to the REST API recordings reference of the Zoom plugin in Anthropic's knowledge-work-plugins repository. Two include the shared screen: `shared_screen_with_speaker_view` is the screen share plus the speaker, and `shared_screen_with_gallery_view` is the screen share plus the gallery. The other two hold a single view: `active_speaker` is the speaker view only, and `gallery_view` is the gallery view only. The speaker-only type is named `active_speaker`, which differs from the `speaker_view` wording used in the screen-share type.